**Q: If my deployed agent's work keeps falling short of the rubric, does it retry forever?**

No. A `user.define_outcome` event, which gives the agent a task and a grading rubric, has an optional `max_iterations` field. It sets how many evaluation-to-revision cycles run before giving up. Leave it out and you get the default of 3; the highest value allowed is 20. This applies to events in the `initial_events` of `POST /v1/deployments`, in the Claude API's Managed Agents beta. The event below allows five cycles:

```json
{
  "type": "user.define_outcome",
  "description": "A migration guide for the new schema.",
  "rubric": { "type": "text", "content": "Every renamed column is covered." },
  "max_iterations": 5
}
```